Moving a car wash chain's loyalty agent to `claude-opus-5-6` looked like a one-field change, yet the update from the company's Go service isn't accepted. The agent still has an old operation called `ant__points_balance`.

In Claude Managed Agents (beta, header `managed-agents-2026-04-01`), an agent whose custom tool has a name starting with `ant__` accepts an update only if the update sends `tools` without that name. The field is `Tools` in Go and C#. An update that leaves the tool list out doesn't meet the condition, and neither does one that resends the old name.

The fix is to rename or remove the tool in the next update. A renamed entry for the list could look like this:

```json
{
  "type": "custom",
  "name": "loyalty_points_balance",
  "description": "Get the current points balance for a member",
  "input_schema": {
    "type": "object",
    "properties": {
      "member_id": {"type": "string", "description": "Member ID"}
    },
    "required": ["member_id"]
  }
}
```